As little as about a day after a request may be all the time you have before Anthropic deletes data it couldn't write to your Amazon S3 bucket, if you're on a platform other than Claude Platform. Claude Platform has a later point, about 72 hours after the request. Both times are counted from the request, and both apply to Sealed Safety Data, the encrypted prompts, responses, and model reasoning of the Enterprise Frontier Safeguards beta.